A team that arrived without a written playbook can leave with one to circulate, maintain or give to a new hire. The document is standalone and team-facing, and it carries the same content just captured for the team's practice profile. It is offered only when no playbook was uploaded, at the close of Part 2 of the cold-start-interview skill in the commercial-legal plugin of Anthropic's claude-for-legal repository.